**`getAudioHelper()->subscribe()`**

`getAudioHelper()->subscribe()` turns on raw audio callbacks in the Zoom Video SDK for Linux. It is called on the audio helper, whereas raw video and raw share data come from per-user pipes such as `GetVideoPipe()`. After subscribing, the app implements the callback for the form of audio it wants: `onMixedAudioRawDataReceived()` delivers mixed audio, and `onOneWayAudioRawDataReceived()` delivers per-user audio.

```cpp
IZoomVideoSDKAudioHelper* audio = sdk->getAudioHelper();
audio->subscribe();  // For raw audio callbacks
```